`/scaffold-commerce-agent`, `/add-commerce-flow`, `/author-commerce-evals`, and `/review-commerce-agent` are the four commands of the Claude Code plugin shipped with Claude for commerce, an open-source blueprint for shopping and merchant agents. The first scaffolds a new agent after interviewing you about your stack. The second adds one flow to an existing agent. The third builds an eval suite with a replay gate for CI. The fourth compares an agent you already run with the reference. As a set, they take a project from nothing to a tested agent.